Keeping Claude's behavior in line with what your automation set is easier when hand edits in claude.ai and Slack are mostly refused. Claude Enterprise organizations that drive Claude Tag from scripts or Terraform through the beta Claude Tag API have an organization setting for this. Expect it to stop the majority of manual changes rather than all of them, since some remain allowed as exceptions. The setting is called Claude Tag read-only mode.